Rapid swings in how much a Claude Enterprise member uses Claude become visible in fourteen days of cost data broken out by person and by day. That breakdown arrives as one row per member per day with usage, so stopping at the first page can leave a member's history incomplete, and every page has to be collected. The request goes to the Usage and Cost Analytics API with a 2-week date range, a `"1d"` bucket width, grouping by actor and a `limit` of 1000. In Python, the method is `client.beta.organization.analytics.cost.list`.

```python
import anthropic

client = anthropic.Anthropic()

cost_rows = client.beta.organization.analytics.cost.list(
    starting_at="2026-06-09T00:00:00Z",
    ending_at="2026-06-23T00:00:00Z",
    time_bucket_width="1d",
    actor_types=["user_actor"],
    group_by=["actor"],
    limit=1000,
)

for cost_row in cost_rows:
    actor = cost_row.group.actor
    if actor is not None and actor.type == "user_actor":
        print(f"{actor.user_id} {cost_row.starting_at}: {cost_row.cost.amount}")
```